A `memory_store` entry in `resources` attaches a memory store when a Claude Managed Agents session is created, and the shape is identical for self-hosted and cloud environments. A session accepts up to 8 stores. On self-hosted environments the worker must come from the Python, TypeScript or Go SDK, and the feature is not available on Claude Platform on AWS or Claude Models on Google Cloud (Anthropic managed).

```python
resources=[
    {"type": "memory_store", "memory_store_id": store_id, "access": "read_only"},
]
```